**The `open_telemetry` client option in the Anthropic Ruby SDK**

`open_telemetry` is a client option tied to the native OpenTelemetry tracing that the Anthropic Ruby SDK added in version 1.79.0 (2026-10-14). If an app registers a global tracer provider, the upgraded SDK creates spans with it, and those spans are exported with the rest of the app's traces. Requests also get trace context headers from the global propagator. Passing this option to the client disables tracing:

```ruby
open_telemetry: false
```

An environment variable disables it as well:

```
ANTHROPIC_OPEN_TELEMETRY=false
```